Decisions at Jordan's marketing agency get buried once a thread passes fifty replies. People mark settled threads with a :decided: reaction, but nobody copies them into the log.

Jordan already saved a custom skill in Claude Cowork, /decision-log, which turns a thread into a log entry by the team's rules. A scheduled task, which Claude runs at set times, can run that skill automatically:

```
Set up a scheduled task for weekdays at 5pm: check #marketing-ops and #leadership for threads with a :decided: reaction since the last run, run /decision-log on each, and append to decision-log.md in Decisions.
```

Each weekday at 5pm, threads marked decided since the last run are appended to the log. Because Decisions is a folder on Jordan's computer, the computer must stay on and awake with the Claude desktop app open.